Daniel runs the deployment pipeline for a game studio. The pipeline authenticates to Anthropic with an Admin API key, and he is about to add a step that attaches the studio's own storage bucket to a workspace. He wonders whether the existing credential is enough.

It is not. In the Anthropic Terraform provider, the bucket (`anthropic_beta_external_storage`) is attached through the `inference_data_privacy` setting on `anthropic_beta_workspace`, and an Admin API key can't set `inference_data_privacy`. Setting it takes one of these credentials:

- an API key that belongs to a user
- an API key that belongs to a service account
- an OAuth token

Daniel needs to give that step one of the three. Changing the credential is separate from another requirement: `efs-2026-10-01` must also be listed in `betas` for the field to be accepted.